Un-steered Claude Fable 5, meaning the model with no instruction shaping the behavior, can elaborate more than a task needs. This is especially likely at higher settings of effort, the control over intelligence, latency, and cost. Typical forms include surveying options it won't pursue, explaining root causes at length, producing heavily structured PR descriptions, and writing comments that narrate what the next line does.